**Q: "Verification pass" vs. "restrict outside knowledge": same thing?**

No. Claude Academy's Introduction to Evals course lists them as two separate ways to make unsupported answers rarer. An unsupported answer, or hallucination, is one that the document doesn't back up.

A verification pass is a second request to the model, and its job is to check the answer that the first request gave.

Restricting outside knowledge is an instruction: you tell the model to answer from the document alone and to leave out what it learned in training.

Both sit alongside three more basic steps for a Claude prompt, which are letting the model say "I don't know," having it quote before answering, and having it cite back to the document.